**Q: I'm fairly sure the Oak connector has tools organised by key stage and by programme. Is that so, and what are they called?**

That's correct. The Oak National Academy connector for Claude, whose resources span Key Stages 1 to 4 of England's national curriculum, lists five key stage tools:

- `get-key-stages`
- `get-key-stages-subject-assets`
- `get-key-stages-subject-lessons`
- `get-key-stages-subject-questions`
- `get-key-stages-subject-units`

It lists four programme tools as well:

- `get-programmes`
- `get-programmes-assets`
- `get-programmes-questions`
- `get-programmes-units`

Each group has an assets tool, a questions tool and a units tool. Of the two groups, only the key stage one has a tool with "lessons" in its name, `get-key-stages-subject-lessons`.